**My Claude Managed Agents agent has a custom tool with a permission policy. Does the platform block the call for me, or do I need to check something?**

You need to check. In Claude Managed Agents (beta), your own application executes custom tools, so acting on the policy is your code's job. Each custom tool call arrives as an `agent.custom_tool_use` event, and before running anything you read its `evaluated_permission` value, which is `allow`, `ask` or `deny`. The field is named `evaluatedPermission` in the Java and PHP SDKs and `EvaluatedPermission` in the C# and Go SDKs. An application that ignores the value can end up executing calls that were denied or that are still waiting for approval, so add the check before you attach a policy to the tool.